**Q: What is "coordinate bash" in the math-olympiad plugin, and how should the axes be set up?**

A: Coordinate bash means placing a geometry configuration in coordinates and computing everything explicitly. The solver heuristics file in Anthropic's math-olympiad plugin calls it "Ugly but reliable" and describes the algebra as heavy but mechanical. Coordinates should be chosen to kill degrees of freedom, for instance by putting the origin at a center and running an axis along a line.

The file works one setup out. Take two circles with centers M and N and radii r and R, and set M=(0,0) and N=(d,0). The points where the circles intersect then have x-coordinate (r²+d²−R²)/2d.